A hobbyist writing his own Model Context Protocol (MCP) server for a home weather station finds that one client's requests fail. The client sends its header names in lowercase, and his code compares them letter for letter.

The conformance tests in SEP-2243 (created 2026-02-04, Final), which defines the `Mcp-Method` header for the Streamable HTTP transport as a mirror of the body's `method` field, separate names from values:

```
mcp-method: tools/call    -> MUST accept
MCP-METHOD: tools/call    -> MUST accept
Mcp-Method: TOOLS/CALL    -> MUST reject
```

Header names are case-insensitive, so his lookup has to ignore case. Method values are case-sensitive, so lowercasing the value before comparing would be a mistake in the other direction: an uppercase `TOOLS/CALL` must be refused. SEP-2243 preserves the design as accepted; the current MCP specification is authoritative for anything changed since.